**Finding out whether Claude's self-checks are working**

When tests start catching the problems that reviewers once caught, the time spent reviewing each pull request (PR) should drop, and PR metadata shows whether it has. An incident tracker supplies a second number, the change failure rate. Claude Academy's AI-native SDLC playbook classes both as lagging indicators of the feedback loop, its term for Claude verifying its own work. How often agent-written changes pass CI on the first attempt, the first-pass CI success rate, is the playbook's leading indicator.